**Q: How does each fresh judge in a math-proof siege run learn what the problem is?**

Every `math-proof-judge` launch gets one fixed addition. After the brief, the orchestrating session appends a blank line, an introductory line and the complete contents of DIR/problem.md, where DIR is the run directory. The text is copied byte for byte, never from memory and never retyped, so the judge's first request already contains the problem. The introductory line reads:

```
Problem statement (for reference — DIR/problem.md is the authoritative text; go by the file wherever this copy differs or looks garbled):
```

The copy is reference material only and changes no instruction in the brief. DIR/problem.md remains authoritative, and the judge still must not copy the problem statement into the query files it writes for workers.